After two weeks of leave, Ifeoma returns to her job as an operations lead at an architecture studio. Several teammates have been updating a shared add-on while she was away, and she wants to see its releases in order, with the most recent at the top.

List Plugin Versions answers this. It belongs to the beta organization Plugins API on the Claude platform and is a `GET` request on the Plugin's versions path:

```
GET /v1/organizations/plugins/{plugin_id}/versions
```

Ifeoma replaces `{plugin_id}` with the ID of the Plugin she is checking. The endpoint lists that Plugin's versions, newest first, so the latest release leads the list and older ones follow it. She does not have to sort anything to find the most recent work. The same path with `POST` does something different: it creates a version of an organization-owned Plugin, so for reading the history she uses `GET`.